**People keep mentioning a "verifier" and a "challenge" for Zoom sign-in, and I can't keep them straight. What's the actual sequence?**

Both are part of PKCE (Proof Key for Code Exchange). As the zoom-oauth skill in the partner-built Zoom plugin (anthropics/knowledge-work-plugins) describes it, the client app first generates a random value, the `code_verifier`, and then creates `code_challenge = SHA256(verifier)`. The challenge travels first: the client sends it to `/authorize` and gets an authorization code back. The verifier travels second, in the request to `/token`. Zoom then checks that SHA256(verifier) equals the challenge, and only after that check does it return the access token.